**Q: An MCP server I use in Claude Code keeps stopping mid-task to pop up a dialog asking me things. Can something handle those for me?**

Yes. Those requests are called elicitations, and Claude Code fires an `Elicitation` hook event whenever an MCP server asks for user input mid-task. A hook on that event has four options: answer the request on your behalf, decline it, cancel it, or step aside and let the interactive dialog appear.

For the first three, the hook exits with code 0 and prints JSON containing a `hookSpecificOutput` object with an `action` of `accept`, `decline`, or `cancel`. Claude Code passes that answer to the MCP server, and you never see a dialog. The hook's matcher matches the MCP server name, so you can limit it to the one server that interrupts you.